The Claude Enterprise Analytics API, under the rule Anthropic announced on Nov 20, 2026, counts a chat in Chat and Cowork unified as a session one UTC day at a time. Counting begins the first time that day that Claude successfully runs a Bash command, creates a file or edits a file in that chat, and it lasts until the UTC day ends. The rule is rolling out to chats gradually.